A graphics specialist supporting analysts is handed revenue and valuation data for a new stock report and is about to draw everything as pie charts. The quality checklist in the initiating-coverage skill, which belongs to the equity-research plugin in Anthropic's anthropics/financial-services repository, prescribes other forms for four charts. Revenue by product is a stacked area chart. Revenue by geography is a stacked bar chart. The DCF sensitivity, showing how the discounted cash flow valuation shifts when inputs change, is a 2-way heat map with color coding. The valuation football field, which lays valuation ranges side by side, is a horizontal bar chart. For the remaining charts in the initiation report, the checklist's chart requirements ask only that they be actual image files.